Priya attached three checks to file writes in her Claude Code plugin and assumed the second would read what the first had found. Her results change from run to run, and she can't see why.

The plugin-dev hook-development skill explains that all hooks matching an event run in parallel. Hooks are scripts or prompts triggered by Claude Code events, and in a configuration like this one, all three run in parallel:

```json
{
  "PreToolUse": [
    {
      "matcher": "Write",
      "hooks": [
        {"type": "command", "command": "check1.sh"},  // Parallel
        {"type": "command", "command": "check2.sh"},  // Parallel
        {"type": "prompt", "prompt": "Validate..."}   // Parallel
      ]
    }
  ]
}
```

As a result, hooks don't see each other's output, and their ordering is non-deterministic. The skill says to design hooks for independence and not to rely on execution order, so Priya should rewrite `check2.sh` to do its job without anything from `check1.sh`.